# Test plan: a request builder that uses inline tool definitions

Scope: a module that builds Claude API requests under the betas `inline-tools-2026-09-15` and `mcp-client-2026-09-15` (the latter available on the Claude API and Claude Models on Google Cloud (Anthropic managed)). It defines tools *by value*, in `tool_addition` blocks inside appended `role: "system"` messages. A *deferred* tool is one with `defer_loading: true`.

| Case | Setup | Expected result |
|---|---|---|
| Retry | Append a definition identical to the current one | No change to the tool |
| Revision | Append the same name with a new description | The tool is replaced from that message on |
| Name clash | Reuse a name for a different type of tool | 400 |
| All deferred, no addition | Every entry in `tools` is deferred and `messages` has no `tool_addition` | 400 |
| All deferred, exception | Same `tools`, with the inline tools header and a `tool_addition` in `messages` | No 400 for this reason; the first tool defined by value costs one full cache miss |
| Listing first | The API fetched tool lists from two MCP servers | The response starts with two `mcp_tool_listing` blocks, which a parser that reads `content[0]` must skip |

The builder should avoid both all-deferred cases in production by keeping one non-deferred tool in `tools`, and a tool search tool counts toward that.

Two further rules can be checked locally in Python before anything is sent. `cache_control` may sit on the block or in the definition but not on both, and a deferred definition may never have it:

```python
def check_cache_control(block):
    definition = block["tool"]["definition"]
    assert not ("cache_control" in block and "cache_control" in definition)
    if definition.get("defer_loading"):
        assert "cache_control" not in definition
```